**Suppose the right tunnel lists our install's CA as revoked. Can that wait, and can I throw away the old fingerprint?**

No on both counts. This case arises while correcting the domain or ID of a Claude Enterprise MCP tunnel with a setup-issued server certificate. If an Owner (Owner or Primary Owner) finds your install's certificate authority (CA) fingerprint revoked under **Certificates** on the correct tunnel's page, replace the CA that setup created right away.

Record the old fingerprint. The later cleanup uses it twice: when you compare CA fingerprints with the wrong tunnel's installs, and when an Owner revokes credentials on the wrong tunnel's page. Those two cleanup steps apply only if another tunnel was involved.

A research preview tunnel follows this procedure only on release 3.0.0 or later.